**What's the difference between Zoom's `meeting:read` and `meeting:read:admin` scopes?**

The descriptions differ in whose meetings they cover. The classic OAuth scopes reference in the Zoom plugin for Claude (`partner-built/zoom-plugin` in the `anthropics/knowledge-work-plugins` repository), which draws on Zoom's developer docs, describes `meeting:read` as "View your meetings" and `meeting:read:admin` as "View all user meetings". A scope here is a named permission with a list of associated APIs, and these two scopes have identical lists. Each one names the same 18 APIs, such as Get a meeting, List meetings and Get past meeting details, only in a different order. Moving from the plain scope to the admin scope adds no API to the list.